To validate, look up and search US healthcare providers by National Provider Identifier (NPI) from Claude Code, a user first adds the healthcare marketplace:

```
/plugin marketplace add anthropics/healthcare
```

Next comes the plugin itself:

```
/plugin install npi-registry@healthcare
```

Claude Code must then be restarted, and running `/mcp` shows whether the server is connected. These four steps set up the NPI Registry integration.